`vendor-ai-review`, a contract review skill in the `ai-governance-legal` plugin of Anthropic's claude-for-legal repository, states that vendor AI terms have historically varied widely on whether API inputs can be used to train or improve models. By its account, some vendors permit this by default, others prohibit it, and many have changed their position over time. The skill therefore tells Claude not to assume any particular vendor's current stance without reading the specific agreement under review.